Commercial teams that sell into healthcare and life sciences are the audience for one entry in the Claude marketplace, which presents itself as an always-on account intelligence layer for them. That entry is Revealed. The short line beneath its name on the marketplace page reads "Always-on sales intelligence for healthcare," while the fuller description adds life sciences alongside healthcare.